**I've built a few Electron integrations. If we move raw data around in a Zoom Meeting SDK app, I assume encryption alone doesn't meet the plugin's baseline and we need access controls too. Correct?**

Correct. The security baseline in the Meeting SDK Electron setup guide, from the partner-built Zoom plugin in Anthropic's knowledge-work-plugins repository, reads: "Gate any raw data transport with encryption and access controls." Both measures are named, so encrypting the transport without restricting who can reach it satisfies only half of the rule. The word "any" makes the rule apply to every raw data transport in the integration. It is one of three baseline items, along with keeping the SDK secret off the client and validating IPC boundaries between renderer and main process.